**Q: I'm new to finance, and I keep seeing the words "breaks" and "controllers" in coverage of Morgan Stanley's work with Claude. What do they mean?**

A break is a difference between financial records, a place where entries that are being compared don't match. Controllers are finance staff. Anthropic's December 18, 2026 article on Morgan Stanley described their role at month-end: when the firm closes its books each month, controllers trace information across multiple systems to find out why some records don't match. Morgan Stanley worked with Anthropic to build an AI agent that helps controllers carry out that investigation and identify what caused each difference.